How many Idira Secure Workload Access trust domains do you run, and can Anthropic reach each one's issuer? The answers shape Workload Identity Federation for the Claude API. Two trust domains mean two sets of signing keys and two issuer URLs, and therefore two federation issuers. An issuer that isn't public has to give Anthropic its public keys by a different JWKS source mode, because the mode that depends on a public issuer, `discovery`, can't be used for it.